On the bus home, a nursing student named Devon remembers that he used Claude on a computer in the college library and walked away still signed in. The library is closed until Monday, so he can't go back to that machine.

Devon can log out of all active sessions of his Claude account from the web version of Claude. The feature is particularly useful in two cases: when someone forgot to log out on a shared device, as Devon did, and when someone suspects unauthorized access to their account. From any web browser, he signs in at claude.ai, goes to Settings > Account, clicks "Log Out" and confirms. The library browser is signed out immediately, and so are his own devices. The Claude mobile apps for iOS and Android don't currently offer this option.